Three questions about a user's feature request are beyond any tool: whether it is a core need or a nice-to-have, whether it belongs to one customer or represents a whole segment, and whether the true problem lies upstream in onboarding instead of in the absent feature. That claim is the reason Anthropic's Founder's Playbook gives for keeping a human in the feedback collection loop during a startup's minimum viable product stage.